Claude for iOS 1.260916 or later and Claude for Android 1.261123 or later keep chat search terms out of the request URL. Members of a Claude Enterprise organization with a customer-managed encryption key (CMEK) who run earlier versions get this behavior by updating the app. On the earlier versions, chat search sends the typed terms in the URL, where they might be recorded in logs outside your key.